Renata set out her team's preferences on AI vendors months ago, and she now suspects that some signed contracts say something else. The vendor-ai-review skill, in the ai-governance-legal plugin of Anthropic's claude-for-legal repository, states its purpose around exactly this split. The plugin's cold-start interview, its first-run setup conversation, captures what the team wants. The vendor-ai-review skill checks what the team actually agreed to and flags the gaps between the two. In the skill's words, "Vendor AI terms are where your governance positions actually get tested." To see the difference for one supplier, Renata can run `/ai-governance-legal:vendor-ai-review` with the vendor's name or the contract attached; its description lists "what did we agree to with [vendor]" among the requests it serves.